A review that should happen every day, or any other automation that repeats, can be triggered by a schedule in Claude Code. You choose how often the work runs, and Claude carries it out in the CLI, in Desktop, or in the cloud. Recurring work of this kind is handled by the feature called scheduled tasks.